**Detecting bots and account takeovers from Claude**

Someone who wants to spot bots, account takeovers or other suspicious activity while working in Claude can do so by querying identification events and managing a workspace on a device intelligence platform. The Claude marketplace lists a connector for this under the description "Fraud prevention through device intelligence." That connector is the Fingerprint MCP Server, which gives Claude a direct connection to Fingerprint's platform.